Does Claude label similar tickets alike, pick up new categories quickly, cope with other languages and unusual requests, treat customer groups fairly, work from little context, and explain its choices well? These seven questions correspond to the LLM-specific measures for a ticket router built on Claude: classification consistency, adaptation speed, multilingual handling, edge case handling, bias mitigation, prompt efficiency, and explainability score. Developers should settle them jointly with the support team, attaching a measurable benchmark, threshold, or goal to each. Together they form the project's success criteria.